**What a drawing test for a Claude Code mod can and can't confirm**

How an app paints a mod's layout is outside what an automated test checks, so anyone who changes a layout should also open a real Claude Code session and look at it. A test can still detect an element tree that is invalid for the app given as `surface` to `$.ui.mount`, such as `'terminal'` or `'desktop'`. To do that, it searches the drawing for an element added by the mod's hook, using the handle's `find` method.